Months after shipping an update, the lone developer of a real estate agency's iOS app is asked what changed when he last replaced the Zoom library used for virtual viewings. He opens the downloaded package, hoping for a history of changes, and finds no list there.

The Zoom plugin's iOS versioning and compatibility reference explains why. The plugin is a partner-built Claude plugin in Anthropic's knowledge-work-plugins repository, and the reference is part of its Meeting SDK skill. It notes that the changelog file in the Zoom iOS Meeting SDK package only links externally, so the package itself doesn't spell out the changes.

Its advice is to "keep your own integration delta notes per release." A delta is the difference between one release and the next, so the developer writes a note for each SDK release he adopts, recording what changed for his integration.